Pushing authorization parameters, exchanging a code for tokens, and revoking a token have something in common in Claude Platform OAuth, a beta service: each is a `POST` to `auth.claude.com` in which your app authenticates itself. The body carries `client_id` plus a client assertion, a short-lived JWT signed by your identity provider, unless a confidential client sends `client_secret` instead. The standard behind the assertion method at the PAR, token, and revocation endpoints is JWT client authentication, RFC 7523.